**Code review: return types in an admin module using the Anthropic Rust SDK**

The module wraps several `client.organization()` calls from the Anthropic Rust SDK (anthropic-sdk-rust). The calls are valid, but the author's comments about what awaiting them returns need corrections.

```rust
// expects ServiceAccountWorkspaceMember
let a = client.organization().workspaces().service_accounts().remove(sa_params).await;
// expects RbacGroup
let b = client.organization().rbac_groups().delete(group_params).await;
// expects SpendLimitIncreaseRequest
let c = client.organization().spend_limits().increase_requests().approve(approve_params).await;
// expects a Page
let d = client.organization().compliance_settings().retrieve(settings_params).await;
```

**`a`:** `remove(ServiceAccountRemoveParams)` returns `ServiceAccountRemoveResponse`. It sends `DELETE` to `/v1/organizations/workspaces/{workspace_id}/service_accounts/{service_account_id}`. On that path, `ServiceAccountWorkspaceMember` comes from `retrieve(ServiceAccountRetrieveParams)` with `GET` and `update(ServiceAccountUpdateParams)` with `POST`.

**`b`:** Deleting an RBAC (role-based access control) group with `delete(RbacGroupDeleteParams)` returns `DeletedRbacGroup`. The other two methods on `/v1/organizations/rbac_groups/{rbac_group_id}` give `RbacGroup`: `retrieve(RbacGroupRetrieveParams)` over `GET` and `update(RbacGroupUpdateParams)` over `POST`.

**`c`:** `approve(IncreaseRequestApproveParams)` returns `IncreaseRequestApproveResponse`. Its counterpart `deny(IncreaseRequestDenyParams)` is the decision that returns `SpendLimitIncreaseRequest`. They post to `/v1/organizations/spend_limit_increase_requests/{spend_limit_increase_request_id}/approve` and `/deny`. If later code needs a `SpendLimitIncreaseRequest`, `retrieve(IncreaseRequestRetrieveParams)` fetches one with `GET /v1/organizations/spend_limit_increase_requests/{spend_limit_increase_request_id}`, and `list(IncreaseRequestListParams)` fetches `Page<SpendLimitIncreaseRequest>` from `GET /v1/organizations/spend_limit_increase_requests`. Mocked URLs in tests should match those paths, which have no `spend_limits/` segment.

**`d`:** `retrieve(ComplianceSettingRetrieveParams)` returns `OrganizationComplianceSettings`, with no `Page` around it. So does `update(ComplianceSettingUpdateParams)`. They send `GET` and `POST` to `/v1/organizations/compliance_settings`, a path without an ID.